A bootcamp student named Luis has a dev server running on his laptop. The page loads blank, and he suspects an error in the browser console but isn't sure how to get Claude to look at it.

With the Claude Code VS Code extension, Claude can use Chrome to check for him. After going through the Claude in Chrome prerequisites, Luis types this in the prompt box at the bottom of the chat panel:

```text
@browser go to localhost:3000 and check the console for errors
```

The `@browser` part marks the prompt as a browser task, and the words after it describe what to do. `localhost:3000` is only an example address, so Luis replaces it with the address of his own app. Claude opens a new tab to carry out the check.